`sample_data/` is the directory where the Skills Cookbook in anthropics/claude-cookbooks keeps the financial datasets for its examples. According to skills/CLAUDE.md, data added there should be realistic financial data, stored as CSV when it is tabular and as JSON when it is structured. Files need headers and proper formatting, notebooks reference them with pandas, and file sizes should stay reasonable, meaning under 100KB.